Each time the grader in a Claude Managed Agents (beta) session picks up the agent's work to score it against the rubric, the client is told which pass this is. Numbering is 0-indexed, so the initial evaluation is `0` and the one following the first revision is `1`. That number is the `iteration` field of the event below, whose type is `span.outcome_evaluation_start`:

```json
{"type": "span.outcome_evaluation_start", "id": "sevt_01def...", "outcome_id": "outc_01a...", "iteration": 0, "processed_at": "2026-03-25T14:01:45Z"}
```